The Team plan for research labs is a Claude plan from Anthropic that is available for nonprofits and academic institutions. Anthropic states this availability on its Claude for Life Science Teams page, in a note placed alongside its listings of the Pro, Max, Team and Enterprise plans for life science users.